**Q: I'm auditing our Claude API agent harness for places where it breaks preserved thinking. What should I write down for each edit I find?**

Preserved thinking ties each `thinking` block's signature to the system prompt, tools and messages that came before it, so any rewrite of earlier history counts as an edit. Record four things per confirmed edit: the cause in the API's own words (the `pattern`), the site in your code, the traffic class it occurs on, and whether it is deliberate or accidental. A compaction your product relies on is deliberate, and so is a user-invoked reset that starts a new conversation. A timestamp nobody needed in the system prompt is accidental, as is a plugin that lands inline on request 2.